**Surely PwC's view is that non-technical staff should begin with Claude chat and move up to Claude Code later?**

PwC partner Ussama Baggili argues the opposite. In a Q&A with Anthropic, he described hearing people say, "Maybe we'll start with chat and then graduate to Claude Code," on the grounds that Claude Code is too complicated for people to want to use right away. Baggili called that thinking "very limited." His opinion is that beginning with Claude Code is a more optimal and natural path for continued progress into more technical work. Anthropic's Q&A describes PwC as putting business users on Claude Code from day one.